**Q: I'm new to Claude Code and have a whole online store to build. How do I split that up?**

Break it into a series of prompts and give each one a single clear objective. That is the recommendation for complex work in Anthropic's guide "How to scale agentic coding across your engineering organization," and its example fits a store closely. The three prompts are sent one after another:

1. "Create the database schema"
2. "implement product catalog API"
3. "add shopping cart functionality"

Each command asks the agentic coding tool for one thing, and the next is issued afterward. Anthropic calls these sequential prompts and suggests them whenever the work is complex.